# How to run a CLI-installed plugin's skill from the Python Agent SDK

A plugin that you installed through the Claude Code CLI, for instance with `/plugin install my-plugin@marketplace`, also works in the Claude Agent SDK. The SDK loads plugins from local directories, so you give it the path of the installed copy.

1. Look under `~/.claude/plugins/`, where CLI-installed plugins are kept, and find the plugin's installation path.
2. Write that path out in full, because the SDK does not expand a leading `~`.
3. Put the path in the `plugins` list of `ClaudeAgentOptions`, with `"type": "local"`.
4. Send the skill's name as the prompt, in the form `/plugin-name:skill-name`.

In the program below, replace the value of `PLUGIN_PATH` with the path from step 1. The example assumes the plugin is called `my-plugin` and has a skill called `greet`.

```python
import asyncio
from claude_agent_sdk import query, ClaudeAgentOptions, AssistantMessage, TextBlock

PLUGIN_PATH = "/absolute/path/to/my-plugin"


async def main():
    async for message in query(
        prompt="/my-plugin:greet",
        options=ClaudeAgentOptions(
            plugins=[{"type": "local", "path": PLUGIN_PATH}]
        ),
    ):
        if isinstance(message, AssistantMessage):
            for block in message.content:
                if isinstance(block, TextBlock):
                    print(f"Claude: {block.text}")


asyncio.run(main())
```

Python iterates over the result of `query()` with `async for`. An `AssistantMessage` holds a list of blocks in `message.content`, and the code prints `block.text` for the blocks that are `TextBlock` instances.

The slash prompt is only needed when your program wants to choose the skill itself. With an ordinary prompt, Claude can still invoke a skill from the plugin's `skills/` directory autonomously when that skill is relevant.